**I'm new to Claude Managed Agents and poking at deployments through Terraform. If a deployment has an uploaded file attached, how do I find out where it ends up inside the container?**

Look at `mount_path` on the file resource. The Anthropic Terraform provider's `anthropic_beta_deployments` data source lists each deployment's attached resources, and a file appears under `items.resources.file` with two read-only strings. One is `file_id`, the ID of a previously uploaded file. The other is `mount_path`, the mount path in the container. Its default is `/mnt/session/uploads/<file_id>`, so a file mounted at the default location sits in the uploads directory under a name taken from its ID.